**Why a RAG pipeline can miss the exact term a user typed**

A developer building a retrieval-augmented generation (RAG) pipeline with the Claude API may notice that retrieved sections feel on-topic yet do not contain the precise word or code from the question. This happens when the pipeline ranks passages by how conceptually similar they are to the query instead of checking whether the same terms appear. The method with this behavior is semantic search, and it is the reason that relying on it alone sometimes produces weaker results than expected.